**What comes before running evaluations and measuring a prompt**

Running evaluations and measuring a prompt's performance both depend on having test inputs suited to the job the prompt does. A developer who wants a repeatable way to produce such inputs for a particular use case can ask Claude to create them. In Claude Academy's "Claude with Amazon Bedrock" course, this step is the generation of an evaluation dataset, and it sets up the evaluation runs and performance measurement that come next.